A solar-panel monitoring vendor listed its staff login server first and its partner login server second in the metadata its MCP server publishes. Token requests for customers' Claude agents keep landing on the staff one.

This follows from how workload authorization grants work in Claude Managed Agents (beta, by request). A grant is a short-lived JWT that Anthropic sends to a token endpoint to obtain an access token for an agent. When the protected resource metadata lists several authorization servers, Anthropic uses the first, so the vendor should move the partner server to the top.

The same metadata has a second job: the `resource` parameter of the token request contains the value from it, such as `https://mcp.example.com/mcp`. Before issuing a token, the authorization server must check that `resource` identifies an MCP server this customer is allowed to use.